CWE, short for Common Weakness Enumeration, is a trademark of The MITRE Corporation, which publishes the CWE catalog. The Claude Security plugin for Claude Code uses data derived from that catalog, and its third-party notices state the trademark ownership. Those notices also reproduce MITRE's copyright designation, which reads "Copyright © 2006–2026, The MITRE Corporation."